**Finding out when a Claude Code Security webhook was added**

A newly added outbound webhook in Claude Code Security leaves a compliance record with the webhook's URL in `url` and its tagged ID in `webhook_id`, both of which are required. The scan project's tagged ID goes in the optional `scan_project_id`, and organization-wide webhooks have null there. In the Claude Compliance API, this record has the type `claude_code_security_webhook_created`, and the `activity_types[]` query parameter filters the feed to it:

```
GET /v1/compliance/activities?activity_types[]=claude_code_security_webhook_created
```